`costPriority`, `speedPriority` and `intelligencePriority` are the optional numeric fields of MCP's `ModelPreferences`, which a server sends to influence the client's model choice during sampling. They refer to cost, to sampling speed (latency), and to intelligence and capabilities. For each one, 0 means the factor is not important and 1 means it is the most important factor. The client MAY ignore them, and `ModelPreferences` is deprecated as of Model Context Protocol version 2026-07-28.